# Troubleshooting unexpected Security posture results from the Compliance API

The Compliance API endpoint for current Security posture results returns a rating for controls, the recommended security settings and practices evaluated on the claude.ai Security posture page. A rating is `passed`, `failed`, `not_attested`, or `descriptive`. Several surprises come from attestations, which are statements that people record about how the organization stands on a control.

**Symptom: a control is `passed`, but the team never implemented it.**
`passed` has more than one cause. The control may meet its recommended value, or an attestation of Completed or Accepted risk may be in effect. An accepted risk in effect counts as Passed on automatic and manual controls although the control is not in place. A `passed` rating alone is therefore no proof of implementation.

**Symptom: someone attested Completed, yet the response says `failed`.**
Check whether the control is automatic, meaning that an automatic check compares its current value with the recommended one. When an automatic control is attested as Completed while its check fails, the endpoint response reports `failed`. In general, `failed` means that the control misses the recommended value or is attested as `control_failed`.

**Symptom: a control shows `not_attested`.**
This rating belongs to manual controls, whose result a person decides. It means that no attestation is in effect.

**Symptom: an attested control stays `descriptive`.**
Attesting does not turn `descriptive` into a rating. The value means not rated, and it covers information-only controls (those with no recommended value), controls that do not apply, and controls that could not be read.